**`ToolSearch` check for Zapier in build-connector**

Calling `ToolSearch` for `discover_zapier_actions` is how the build-connector skill in Anthropic's small-business plugin checks, before anything else, whether Zapier is already connected. If the name doesn't resolve and only an `authenticate` / `complete_authentication` pair of tools shows up, Zapier isn't connected yet. Claude then calls the platform's Zapier authentication tool, which returns an authorization URL for the owner to complete in a browser. Once the owner finishes, the rest of the tool set becomes available automatically. This step authenticates the Zapier platform only; each specific app, such as ServiceTrade or QuickBooks, is connected separately.